**What are the arguments to `FileParam::fromString()` in Anthropic's PHP SDK, and in what order?**

The content comes first, the file name second, and the content type follows as a named argument. `FileParam::fromString()` is the way to build the `file:` argument for a Claude Files API upload when the data already sits in a PHP variable:

```php
use Anthropic\Core\FileParam;

$content = "Meeting notes: ship the release on Friday.";

$file = $client->files->upload(
    file: FileParam::fromString($content, 'name.txt', contentType: 'text/plain'),
);
```

Here `$content` is the data to upload, `'name.txt'` is the file name, and `'text/plain'` is the content type. A file on disk uses `FileParam::fromResource()` with an `fopen()` handle instead. The call through `$client->files` carries no beta header and requires SDK version 0.43.0 or later.